**I'm the admin on our Claude for Enterprise plan and can't find the Zero Data Retention toggle for Claude Code anywhere. Where is it?**

There isn't one: Zero Data Retention (ZDR) can't be enabled from admin settings and isn't part of the standard Claude for Enterprise plan. It is available to qualified accounts. To request it, contact sales or your Anthropic account team. The account team files the request internally, and Anthropic reviews it, confirms eligibility and then enables ZDR on your organization. Every enablement action is audit-logged. ZDR is enabled per organization, so any new organization under the same account needs its own enablement.